Reviewing a colleague's change to their Claude Code settings, a security analyst at a publishing house saw an approved address with nothing after the domain. She assumed it covered just the root of the site and asked whether a trailing `/*` had been forgotten.

Nothing was missing. In Claude Code's `allowedMcpServers` and `deniedMcpServers` lists, a `serverUrl` entry identifies a remote MCP server by URL, and a pattern that has no path matches any path. These two entries therefore allow the same thing:

```json
{ "serverUrl": "https://mcp.example.com" }
```

```json
{ "serverUrl": "https://mcp.example.com/*" }
```

Each permits every path on `mcp.example.com`. Each is also limited to port 443, because the hostname is written out in full with no port given, and such a pattern matches only the default port for `https`.